**`source: "config"` in `claude_code.tool_decision`**

`"config"` is the `source` value on Claude Code's `claude_code.tool_decision` OpenTelemetry event for calls decided automatically, without a prompt. The decider can be:

- project settings, personal allow or deny rules, or enterprise managed policy
- `--allowedTools` or `--disallowedTools`
- the active permission mode or the auto mode classifier
- a rest-of-session grant from an earlier prompt in the same interactive CLI session
- the tool being inherently safe
- from v2.1.336, an Agent SDK `canUseTool` callback or `--permission-prompt-tool` tool answering with `decisionClassification: "config"`

The value doesn't reveal which one matched, and no attribute of the event names the rule or setting that refused the call.